**`usageAnalytics.list` opens both usage routes**

`usageAnalytics.list` is the Google Cloud IAM permission for usage data on Claude Models on Google Cloud (Anthropic managed). A caller who holds it can use both of these routes:

```
GET /v1/organizations/usage_report/messages
GET /v1/organizations/analytics/usage
```

The permission is checked on the Anthropic organization. Of the predefined roles, it appears in `roles/claude.admin` only, so someone granted just Claude User or Claude Viewer cannot call either route.